**I always hit `Ctrl+F` to stop all background agents in Claude Code. After updating it doesn't do that. Broken?**

It was moved on purpose. Claude Code 2.1.83 (March 25, 2026) changed the "stop all background agents" keybinding from `Ctrl+F` to `Ctrl+X Ctrl+K`, because `Ctrl+F` had been shadowing readline's forward-char shortcut.

That release made two related keyboard changes. It added `Ctrl+X Ctrl+E`, a readline-native binding, as an alias for opening the external editor, and `Ctrl+G` still worked for that. It also made the actions `chat:killAgents` and `chat:fastMode` rebindable through `~/.claude/keybindings.json`, so you can assign them keys that suit you.